**Architecture confusion:** I keep putting settings on the wrong object in Claude Managed Agents. For a GitHub workflow, what's the rule for agent versus session?

**Answer:** The agent describes what does the work, and the session describes where and on what it runs. With the Python SDK's beta calls, the split is:

| Call | Settings |
| --- | --- |
| `client.beta.agents.create` | `name`, `model` (such as `claude-opus-5-6`), `mcp_servers`, `tools` |
| `client.beta.sessions.create` | `agent`, `environment_id`, `vault_ids`, `resources` |

The GitHub MCP server is therefore declared on the agent, without credentials, and its OAuth credential arrives at session time through a vault listed in `vault_ids`. The repository is also a session matter: it's a `github_repository` entry in `resources`. You link the two objects by passing `agent.id` as the session's `agent`.